**Limit by role**, switched off and confirmed, returns Claude Enterprise Inference hooks to inspecting everyone through the AI security server. The action removes every excluded role and turns **Only selected roles** off. While the switch is on and you choose **Only selected roles** for **Inspect**, a dialog box opens for the first choice of roles. Later additions and removals are made in the role selector under **Inspect**.